**Does the shorter system prompt remove tools?**

*Q: I've avoided `CLAUDE_CODE_SIMPLE_SYSTEM_PROMPT` because I thought it strips out hooks, MCP and most tools. True?*

A: No. The variable only picks between Claude Code's full system prompt and a shorter one whose tool descriptions are abbreviated. Both prompts keep the full tool set, hooks, MCP servers, and CLAUDE.md discovery. You may be thinking of `CLAUDE_CODE_SIMPLE`, a separate variable equivalent to `--bare`.

Set `CLAUDE_CODE_SIMPLE_SYSTEM_PROMPT` to `1` for the shorter prompt on any model. Set it to `0`, `false`, `no`, or `off` to force the full prompt on any model, even where an experiment or server configuration would otherwise select the shorter one.

```bash
export CLAUDE_CODE_SIMPLE_SYSTEM_PROMPT=0
claude
```